**How do I add Anthropic's SDK to a PHP project?**

*I'm starting a small PHP app that needs to call the Claude API. Is there an official package, or do I have to write the HTTP requests by hand?*

There is an official Anthropic SDK for PHP, so you don't need to build the requests yourself. It is distributed through Composer under the name `anthropic-ai/sdk`, and the install command pulls in Guzzle alongside it:

```bash
composer require "anthropic-ai/sdk" "guzzlehttp/guzzle"
```

Run that from your project directory. Afterwards the SDK's classes live under the `Anthropic` namespace, and `Anthropic\Client` is the class you instantiate to talk to the Claude API.